**Q: Turned on `OTEL_RESOURCE_INCLUDE_HOST=1` in Claude Code. What does it add, and where? I don't see anything new on my datapoints.**

You get two attributes: `host.name`, which is the machine's host name, and `host.id`, the operating system's machine ID. Claude Code (v2.1.326 or later) writes them into the resource block of its OpenTelemetry metrics, events, and traces. They are not attached to individual metric datapoints, which explains why you see no change there.

Check how your backend displays resource attributes. With the `prometheus` exporter, the values appear as `host_name` and `host_id` labels on the `target_info` metric. If you need a machine name on datapoints, declare one yourself in `OTEL_RESOURCE_ATTRIBUTES`, whose keys reach datapoints by default.